Contrast results can be reported per element as foreground, background, ratio, required ratio and pass or fail. Keyboard behavior gets its own table with tab order and the effect of Enter/Space, Escape and the arrow keys, and a screen reader table shows how each element is announced and any issue. A ranked list of fixes follows:

```markdown
### Priority Fixes
1. **[Critical fix]** — Affects [who] and blocks [what]
2. **[Major fix]** — Improves [what] for [who]
3. **[Minor fix]** — Nice to have
```

All of this is part of the output template of accessibility-review, a skill in the Design plugin of Anthropic's knowledge-work-plugins repository.